**How do I create breakout rooms from an iOS app using the Zoom Meeting SDK? Can I name them?**

Yes, you can do both. The breakout rooms reference in the meeting-sdk skill of the partner-built Zoom plugin (anthropics/knowledge-work-plugins) uses the `MobileRTCBOCreator` helper, obtained from the meeting service. `createBreakoutRoom:completion:` takes a number of rooms, and `createBreakoutRoomWithName:completion:` makes a single room with the name you give it. Each completion block is handed an `NSError`, which you check to find out whether the call failed.

```objc
MobileRTCBOCreator *boCreator = [meetingService getCreatorHelper];

[boCreator createBreakoutRoom:3 completion:^(NSError *error) {
    if (error) {
        NSLog(@"Error: %@", error.localizedDescription);
    } else {
        NSLog(@"Rooms created");
    }
}];

[boCreator createBreakoutRoomWithName:@"Engineering" completion:^(NSError *error) {
    // Handle result
}];
```